**Q: We've reconnected to a Claude Managed Agents session from C# and confirmed it's still in progress. Can we just start reading the new stream?**

Not quite yet. The new stream delivers only events from after it opened, so a tool call issued while you were away may never appear on it. First go through the whole event history, read with `(await events.List(session.ID)).Paginate()` where `events` is `client.Beta.Sessions.Events`, and answer every call that it shows still waiting. Use the full history for this, and skip events that have no `ProcessedAt`. Before running a custom tool, check that you haven't started that call already. After that, read the new stream and skip any event ID you have handled. These session methods are part of the beta Managed Agents API under `client.Beta`.